**One vault for everyone, or one per customer?**

*We're building a multi-tenant product on Claude Managed Agents. How should vaults be split, and how are entries inside one identified?*

Either layout is supported. A vault is the Managed Agents credential store, and you can create one per tenant or user, or a single shared one, depending on how your application is modeled. Each session points at what it should use through `vault_ids: ["vlt_..."]` at creation.

Inside a vault, the key depends on the credential category. MCP credentials are keyed by the MCP server URL (`mcp_server_url`), and the token is injected when the agent connects to that server. Environment-variable credentials are keyed by `secret_name`, the name of the environment variable.